"How do I make these commands hit our box and nothing else?" asks a new hire on a dental-supply catalog team. The team runs its product-description agent on a self-hosted Claude Managed Agents server, and he has the official SDK and the `ant` CLI installed.

Both tools take their target from the environment. He opens a terminal that he'll reserve for this server and sets two variables there: `ANTHROPIC_BASE_URL` to the server's address, and `ANTHROPIC_API_KEY` to the server API key. From then on, every `ant` command in that terminal reaches the team's server. He can try one:

```bash
ant beta:agents list
```

The terminal has to stay reserved. Claude Code and `docker compose` read the same two variables, so he shouldn't run either of them in it.